A marketing operations specialist has enabled several skills on her claude.ai account and wants a scripted Claude Code job to use them too. Until now she has copied the skill files onto the machine by hand whenever one changed.

Setting `CLAUDE_CODE_SYNC_SKILLS` to `1` makes Claude Code download the skills enabled for her claude.ai account. This requires claude.ai authentication.

```bash
export CLAUDE_CODE_SYNC_SKILLS=1
claude -p "Prepare the weekly campaign summary"
```

She doesn't need the variable at her own desk: terminal sessions where she signs in with her claude.ai account sync these skills without it. If she ever does set the variable for an interactive session, that use requires Claude Code v2.1.323 or later.